The Compliance API session endpoints are generally available for Cowork and Claude Code sessions, according to an entry in Anthropic's claude.com changelog titled "Compliance API session transcripts are now out of beta." Anthropic's stated point of the change is that audit and governance teams can build on these endpoints as a stable part of their process. The entry is listed for Enterprise accounts and is tagged for two departments, Security and Legal.